Registrations for an Anthropic executive dinner doubled within a week, "purely because the right reps had the right event in front of them on Monday morning." That explanation is field marketer Adam Ward's own, given on August 24, 2026, when he called the result recent. He cited it as evidence that his weekly personalized digest for sales reps, built with Claude Code, was working.